A support engineer hears that long Claude Code conversations keep getting shortened, and she wants gateway logs to show why each time.

That shortening is compaction, which summarizes a conversation. The `x-claude-code-compaction` gateway hint header appears on the request that does the summarizing and names the trigger:

- `auto`: the conversation approached the auto-compact window, or idle compaction ran in an interactive terminal session
- `manual`: the developer ran `/compact`
- `reactive`: the API rejected a request as too long

Counting `reactive` values shows her how often a rejection forced the summary. The header is absent on every other request, including one that writes a summary in the background before a compaction.

It requires Claude Code v2.1.273 or later, and an LLM gateway at a custom base URL receives it only with `CLAUDE_CODE_GATEWAY_HINT_HEADERS=1` set.